Before signing off on a new pull request gate for the engineering group, a finance partner named Olu asks what it will cost and which budget line it draws from.

The gate is Claude Approvals, a GitHub check that follows a policy file in the repository and reports who still has to approve a change. It is part of Claude Ship and in public beta for Claude organizations on Team and Enterprise plans.

Approvals bills the organization's usage credits, and it measures the charge by tokens. What it bills for are the Code Reviews and classifier runs that a policy starts. Code Review is the Claude Ship agent that reviews pull requests, and a classifier is a model that judges a question such as how risky a change is. Olu should also count any trial period, because reviews and classifier runs are billed in observe mode, where the policy isn't enforced.